A dated history of a Claude Managed Agents agent needs a number and a time for each entry, and the Go SDK's beta version listing provides both. While iterating with `client.Beta.Agents.Versions.ListAutoPaging`, call `Format` with the `time.RFC3339` layout on the entry's timestamp to get a printable string. The timestamp field is named `UpdatedAt`, and the number field is named `Version`.

```go
iter := client.Beta.Agents.Versions.ListAutoPaging(ctx, agent.ID, anthropic.BetaAgentVersionListParams{})
for iter.Next() {
    version := iter.Current()
    when := version.UpdatedAt.Format(time.RFC3339)
    fmt.Printf("%s -> v%d\n", when, version.Version)
}
if err := iter.Err(); err != nil {
    panic(err)
}
```